**Q: Ugh, my Claude Code workflow died near the end after several agents had already finished their parts. Do I really have to start the whole thing over?**

No. Claude Code 2.1.345 (December 10, 2026) added a way to resume workflows. Open `/workflows` and press `p`. This works for a workflow that failed, like yours, and also for one that you stopped yourself. Agents that had already finished don't run again, so resuming doesn't repeat the parts that were complete. If pressing `p` in `/workflows` does nothing, check your installed version with `claude --version`, since resuming arrived in 2.1.345.